A Word or PowerPoint file downloaded from a Claude Enterprise chat may turn out to contain only text, even though it keeps its original name. claude.ai stores some chat documents, certain PDFs included, as the text it extracted, and the Compliance API can't supply the originals in those cases. Images may likewise differ from the uploaded bytes because a processed copy can be served. Both behaviors follow from how the file content endpoint works: it returns stored content.